Two minutes are budgeted for the basic facts of a case: its name, client, case number and court, whether the user's side is plaintiff or defendant, key dates coming up, and whether it is at pleadings, discovery, summary judgment or trial prep. Claude also asks who the partner and senior associate are, unless the practice is solo or small with no hierarchy. This is Part A of the firm-associate path in `/cold-start-interview`, a skill in Anthropic's claude-for-legal litigation-legal plugin. Part B (theory) and Part C (seed documents) follow at 3–4 min each, and Part D (document review setup) takes 1–2 min.